**Q: We're moving the commerce-agents shopping agent from the Messages API runtime to the Agent SDK one. Product cards will still stream in partway through a turn, right?**

They won't. In `shopping_agent_sdk`, UI arrives after the turn: presentation payloads are collected on the toolset and returned in `result.ui` from `run_turn`, and there is no partial-card stream. Your front end renders the components once the turn has finished.

A second difference to plan for in that move is that this runtime has no Session context block. The shopper's profile, saved memory and cart arrive in the result of the `get_preferences` tool instead, and two tool descriptions are adapted to tell the model so.